**Q: I have a codebase of roughly 600k tokens to send in one prompt. Which Claude models on Microsoft Foundry are too small for that?**

Two of them. Claude Haiku 4.5 and the deprecated Claude Opus 4.5 each have a 200k-token context window on Foundry, which a 600k-token prompt exceeds. Every other Claude model available on Foundry has a 1M-token context window, including Claude Opus 5.6, Claude Sonnet 5.6, Claude Sonnet 4.6, and Claude Fable 5.2. If you wanted a Haiku model for the job, Claude Haiku 5.5 is in the 1M group, and it can be hosted on either Azure or Anthropic.